Tomás, an associate PM at a large retailer's app team, wants to compare two rival shopping apps in Claude Cowork. A colleague at another company told him about a ready-made add-on for this, but he can't add it, because his company's admin manages what gets installed and hasn't made it available.

That add-on is the Product Management plugin, and Tomás doesn't need to wait for it. The plugin offers `/competitive-brief` and other market-analysis skills as a starting point, but it is optional for a competitive teardown. He skips the plugin step, points Claude at his working folder, and writes a plain prompt. It names the two competitors, asks Claude to browse their product, docs, changelog, pricing page and recent reviews, and requests a feature and positioning matrix showing clear wins, exposures and last quarter's unanswered releases.